# Three Habits to Reconsider on Claude Fable 5

Working methods formed on earlier Claude models can hide what Claude Fable 5 is able to do. The table pairs each habit with the recommended practice.

| Habit | Recommended for Claude Fable 5 |
|---|---|
| Trying a new model on easy tasks first | Start at the top of your difficulty range |
| Leaving self-checks unstated on long runs | Ask for self-verification in the prompt |
| Editing skills only by hand | Let the model update skills as it works |

**Task choice.** Testing Claude Fable 5 only on simpler workloads tends to undersell its range, although it handles straightforward tasks reliably as well. Select something harder than you would assign to a prior model. Then have Claude Fable 5 define the scope, put its clarifying questions to you, and complete the task.

**Checking work.** A long-running prompt should state that the work has to be verified, and it matters who does the verifying. In self-critique, the agent reviews its output within the same context that produced it. A verifier subagent is a separate agent that begins with a fresh context and compares the work with the specification. The subagent approach tends to give better results, which is a tendency and carries no guarantee for a given run.

**Skill upkeep.** Skills are reusable task instructions. Claude Fable 5 does well at updating them while it works, using lessons from the current task. An agent that finds mid-task that a skill's steps no longer match the project can revise that skill as part of the run.